# Design note: secrets and network access in Claude Code's Bash sandbox

Bash sandboxing in Claude Code limits shell commands but isn't a security boundary. Two defaults matter together: what a sandboxed command can read, and where it can connect. Whatever a command reads, it can send to any host (website or server) that you allow.

## What commands can read

From v2.1.341 onward, Claude Code hides common credential locations by default. Your other credential files remain readable to sandboxed commands, and secrets exported as environment variables remain visible. The `sandbox.credentials` setting in `~/.claude/settings.json` limits this, with one denial per file, folder or variable:

```json
{
  "sandbox": {
    "credentials": {
      "files": [
        {"path": "~/.git-credentials", "mode": "deny"},
        {"path": "~/.kube", "mode": "deny"}
      ],
      "envVars": [{"name": "GITHUB_TOKEN", "mode": "deny"}]
    }
  }
}
```

Entries under `files` pair a `path` with a `mode`, and entries under `envVars` pair a `name` with a `mode`. To keep Claude's Read tool out too, add a `Read` deny rule.

## Where commands can connect

Allowing no hosts does not mean having no network. The permission mode rules on unallowed hosts by default, so a command may still get through. In the Manual permission mode, the attempt can produce a prompt titled **Network request outside of sandbox**, where **Yes** allows the host for the session. Broad hosts such as `github.com` should not be allowed.

To have unallowed hosts refused without any prompt, set this in `~/.claude/settings.json`:

```json
{
  "sandbox": {
    "network": {
      "strictAllowlist": true
    }
  }
}
```